`/employment-legal:hiring-review`, `/employment-legal:termination-review` and `/employment-legal:worker-classification` are three commands in the employment-legal plugin of Anthropic's claude-for-legal repository. The first reviews an offer letter and restrictive covenants, running a jurisdiction check on non-compete enforceability, pay transparency and required notices. The second flags severance, release, final pay timing and high-risk indicators before the termination decision. The third classifies a worker engagement as employee, IC (independent contractor), temp or vendor, with misclassification gap analysis.